Every time Rosalind's platform team replaces an MCP tunnel's secret, someone is supposed to jot the cause in a shared spreadsheet. Half the rows are blank, and nobody remembers why March's change happened.

The Claude Admin API's Rotate Tunnel Token endpoint, `POST /v1/organizations/tunnels/{tunnel_id}/rotate_token`, can carry that explanation in the request itself. Its optional body parameter `reason` takes free text that is recorded for audit and captured for operational context:

```json
{
  "reason": "Scheduled quarterly rotation"
}
```

The value is a string or null, with a maximum length of 1024. Leaving it out is allowed, so Rosalind would have her wrapper script ask for a reason if she wants one every time.

This endpoint is deprecated. It serves existing integrations during a migration window and will then be removed, and new integrations should use `/v1/tunnels` on the Claude API.